For a standalone Claude Console organization, meaning one with no parent organization, creating a Compliance Access Key (`sk-ant-api01-...`) is not possible. Any Claude Compliance API error fix that depends on such a key, such as making one with `read:compliance_org_data` selected, does not apply to it. The organization can still query the Activity Feed, `GET /v1/compliance/activities`, by using a Console Admin API key (`sk-ant-admin01-...`) that was created while the Compliance API was enabled.